**Error codes added to the Anthropic Python SDK in versions 2.21.0, 2.23.0 and 2.24.0**

`mcp_server_name_invalid` was added as an error code in version 2.21.0 of the Anthropic Python SDK (2026-12-14). `organization_mcp_servers_disabled`, `organization_media_urls_disabled` and `schema_compilation_rate_limit_exceeded` followed in version 2.23.0 (2026-12-18). `cmek_not_approved` arrived in version 2.24.0 (2026-12-21) as an error code for message creation. All five codes date from December 2026.